**A block entry lives in a different team's Bundle. Surely it can't stop my new Claude Tag credential?**

It can. The Claude Tag API (beta, Claude Enterprise organizations only) checks the credential's `allowed_hosts` against block entries for port 443 in any of your Bundles, not only the Bundle that holds the credential. A host or wildcard that overlaps such an entry is refused, even when the overlap involves only some methods or paths. For example, a port 443 block on one path of `api.example.com` is enough to rule out both that host and `*.example.com`.

One other kind of well-formed host is refused as well: a host that no credential can reach, such as one of Anthropic's own.